Matching a Claude Code OpenTelemetry event to its stored message in `~/.claude/projects/*/*.jsonl`, the session transcript, relies on the message's persisted UUID. Three event types carry it: `user_prompt` (command dispatches excluded, since they can yield zero or many messages), `assistant_response`, and `api_response_body` from v2.1.274 on. For `api_response_body`, and for `assistant_response` events lacking a `tool_use_id`, it points at the last transcript entry of the response, the one that the following turn's `parentUuid` chains from. The attribute is `message.uuid`, and joins on it are version-specific because the transcript format can change.